**One offhand remark crowding out the rest**

After interviews for a lab technician post, one panelist wrote that the candidate "seemed rushed", while four others separately praised her careful method. The research group head has seen handwritten summaries list two such points side by side as if they were equal, and he wants to avoid that.

When he has Claude Cowork synthesize the scorecards into a debrief brief, the summary that the panel reads before meeting, he should ask it to weigh the evidence. The phrase to include is "which signals are strong versus anecdotal". That request makes the brief weight a pattern across four scorecards differently from one interviewer's aside. He also keeps the line "Do not recommend hire or no-hire; that decision belongs to the panel", since the weighting is there to inform the panel's own choice.